Suppose a package inside `node_modules/` is edited after a user has approved the eval harness for a Claude app. The recorded sha in the Claude API skill's eval runner will not reflect that edit. The digest takes in only the runner file, a lockfile found next to it or in the working directory of the run, and the files named in `_state.json.harness_paths`. Other files are uncovered unless listed there. The sha is recorded when `runner-scaffold.mjs` is run with `--approve-harness`.